# Worked example: archiving newsletters with a subagent

Suppose newsletters should leave the inbox without manual sorting. In the email-agent demo from Anthropic's claude-agent-sdk-demos repository, a listener (a TypeScript script triggered by an email event) can ask a subagent to classify each new message and then act on the answer.

```typescript
export async function handler(email: Email, context: ListenerContext): Promise<void> {
  const result = await context.callAgent<{ isNewsletter: boolean }>({
    prompt: `Is this email a newsletter?\nFrom: ${email.from}\nSubject: ${email.subject}\n\n${email.body}`,
    schema: {
      type: "object",
      properties: { isNewsletter: { type: "boolean" } },
      required: ["isNewsletter"]
    }
  });

  if (!result.isNewsletter) return;

  await context.addLabel(email.messageId, "newsletter");
  await context.markAsRead(email.messageId);
  await context.archiveEmail(email.messageId);
}
```

The prompt draws on three string fields of the `Email` type: `from`, `subject` and `body`. The remaining strings are `messageId`, `to` and `date`. An `Email` also carries the booleans `isRead` and `hasAttachments`, and possibly a `labels` array of strings, which is optional.

`context.callAgent<T>` takes a `prompt` and a JSON Schema `schema`, and resolves to a structured value of type `T`, here `{ isNewsletter: boolean }`. The schema needs `type: "object"` and `properties`, while `required` may be omitted. No `model` is set, so the call falls back to haiku, the default picked for speed. Adding `model: "sonnet"` or `model: "opus"` would select one of the other two accepted values.

The last three lines use email actions from `ListenerContext`, each given `email.messageId` as the `emailId` and each returning `Promise<void>`. The context also offers `starEmail`, `unstarEmail`, `markAsUnread` and `removeLabel(emailId, label)`.